In most cases, code calling the Claude Tag API can assume that a request rejected with `409` changed nothing. That assumption is unsafe for a reply mode change on a channel that several workspaces of an Enterprise Grid share: the new mode might be in force, and reading the channel settles the question. It's also unsafe for channel setup in this Claude Enterprise beta. The request might have set the channel up even though it reported a conflict, and the error code returned in that case is `slack_channel_set_up_settings_conflict`.